`far-end-camera-request-control` is an event of the Zoom Video SDK for Web that fires when someone requests camera control. The payload always carries `userId`, a number, and `displayName`, a string. Two further fields are optional: `currentControllingUserId`, a number, and `currentControllingDisplayName`, a string. The Zoom plugin for Claude documents the signature as follows:

```typescript
client.on('far-end-camera-request-control', (payload: {
  userId: number;
  displayName: string;
  currentControllingUserId?: number;
  currentControllingDisplayName?: string;
}) => {});
```